A Max, Ultra or Pro subscriber who wants shared Claude Code cloud sessions readable only by people with access to each session's private repositories has to opt in, because that restriction starts out disabled. Even with it enabled, a Remote Control session's link may open for someone who lacks repository access. The setting is the **Require repository access to view your shared sessions** toggle.